**Q: I assumed a Claude Code subagent picks up my chat so far and has the same access as its siblings. Is that how it works?**

No, on both counts. A subagent, which is a separate Claude instance with its own context window, starts fresh: it carries neither the history of the conversation nor any skills that were invoked. Permissions can also differ from one subagent to the next. Anthropic's April 2026 guide to Claude Code subagents gives the example of a research subagent that might have read-only access while an implementation subagent gets full editing capabilities. Several subagents can run in parallel, each with its own permissions.